**`--remove-session-state` and debug logs on the self-hosted runner**

`--remove-session-state` is an option of Claude Code's self-hosted runner that determines whether a failed session's debug log stays on the runner host. Without it, the log remains on the host; with it set, the log does not stay. This matters because Claude Code 2.1.319 (November 6, 2026) removed the upload of a session's debug log at the end of the session.